**Worked example: four CSV rows through tres-wallets-upload**

A user gives Claude a CSV of four wallets while using tres-wallets-upload, the wallet onboarding skill in the TRES Finance plugin for Claude Code. The skill's on-chain rules apply to the rows as follows.

1. **Network `Ethereum`, address `0x` plus 40 hex digits.** The mixed-case name is uppercased and fuzzy-matched to the nearest valid `ParentPlatform` value, the enum of TRES networks. The address satisfies the EVM pattern `^0x[0-9a-fA-F]{40}$`.
2. **Network `tezos`, address `tz1` plus 33 Base58 characters.** This name is normalised too, and the address fits `^tz[123][1-9A-HJ-NP-Za-km-z]{33}$`.
3. **Network `SUI`, address `0x` plus 40 hex digits.** It fails, because SUI and APTOS use `^0x[0-9a-fA-F]{62,64}$`.
4. **Network `SOLANA`, address `invalid-addr`.** It fails the SOLANA rule of 32–44 Base58 characters, `^[1-9A-HJ-NP-Za-km-z]{32,44}$`.

A TRON row would have been tested against `^T[1-9A-HJ-NP-Za-km-z]{33}$`, and a BITCOIN row would have needed 25–62 characters in P2PKH (`1...`), P2SH (`3...`) or Bech32 (`bc1...`) form. Exchanges are exempt from all of these format rules.

Step OC-5 forbids showing the preview until validation (Step OC-4) and the API check for wallets already in Tres have both finished. Suppose that check finds no matches. Claude then prints a plain-text markdown table, not an HTML widget, with these columns:

```
| # | Name | Address | Network | Tags | Status |
```

The summary line follows the form `X new | Y already exist | Z errors`, which here gives `2 new | 0 already exist | 2 errors`. Rows 3 and 4 are listed below the table by row number with descriptions. A warning banner notes the normalised network names and asks the user to confirm them.